**Should we push every Okta group to Claude?**

*Our directory has a huge number of groups. My instinct is to sync them all into Claude Enterprise over SCIM so they're there if we ever need them. Any downside?*

There is one: syncing all of your identity provider's groups can slow page loads in the Groups section of Organization settings. In your IdP, push only the groups you actually intend to use for role-based access control (RBAC) or for spend limits. If Engineering and Marketing are the groups you'll assign to custom roles or give spend limits, push those two and leave the unrelated groups out of the sync.